**Letting Claude write to Microsoft 365**

Claude Desktop on Claude for Government can read through its Microsoft 365 connector but cannot write through it until an administrator grants write permissions. An administrator looking for switches on single tools will find none beyond **Optional tools**. Write permissions are selected under **Access**, which is on the **Microsoft 365** card.